# Questions about token-based credentials in Claude Tag Bundles

These answers concern Create Bundle Credential, the beta Claude API endpoint that stores a secret on a Claude Tag Bundle so that Claude Tag can add it to a session's requests.

**What does a Google Cloud credential need?**
Set `auth.type` to `gcp_service_account_key`, put the service account's JSON key file in `key`, and give `scope` one or more OAuth scopes with spaces between them. Claude Tag gets an access token with the key and sends that token. The key file is never returned.

**Does `subject` mean the same thing for both token types?**
No. For `gcp_service_account_key`, it is the email address of the Google Workspace user to act as, and null means acting as the service account. For `oauth2_jwt_bearer`, the type that signs a JWT to get its token, `subject` is the JWT's `sub` claim, and null sends none.

**How long does each signed JWT last?**
An `oauth2_jwt_bearer` credential uses 300 seconds by default. `jwt_lifetime_seconds` changes that to any value from 1 to 3,600. Its `scope` claim is optional too, and null omits it.

**The create call timed out. Can it be repeated?**
Yes, after a timeout or a 5xx response. The repeat returns HTTP 409 if the credential was stored the first time.

**Why can't a script update or delete one of the Bundle's credentials?**
Look at `read_only` on the credential object. When it is true, the API cannot make those changes, `path_prefixes` comes back as null, and a person edits the credential in claude.ai.